**Could someone show a complete create call for a federation rule in the Anthropic Python SDK? I learn best from a full example.**

This Workload Identity Federation (WIF) rule lets GitHub Actions deploys from a repository's main branch act as a Claude Platform service account:

```python
client = anthropic.Anthropic()

rule = client.organization.federation.rules.create(
    name="gha-deploy",
    issuer_id="fdis_01ABCDEFabcdef0123456789XY",
    match={
        "subject_prefix": "repo:my-org/my-repo:ref:refs/heads/main",
        "claims": {"repository_owner": "my-org"},
    },
    target={
        "type": "service_account",
        "service_account_id": "svac_01ABCDEFabcdef0123456789XY",
    },
    workspace_id="wrkspc_01JwQvzr7rXLA5AGx3HKfFUJ",
    oauth_scope="workspace:developer",
    token_lifetime_seconds=600,
)
```

`issuer_id` names the registered identity provider, and `match` holds the conditions that its JWTs must satisfy: here a subject prefix and a `repository_owner` claim. `target` points at the service account, `workspace_id` enables the rule in that workspace, and the scope is `workspace:developer` with `token_lifetime_seconds` set to 600. The client needs an `org:admin` OAuth token, because this Admin API endpoint does not accept Admin API keys.